# Tabletop exercise: rehearsing the retirement of `acme-claude-retention`

A team walks through retiring its Google Cloud bucket, which holds Sealed Safety Data as customer-owned storage for Enterprise Frontier Safeguards (EFS, in beta). The steps are ordered, and jumping ahead can lose data.

**Starting state.** The open Safety Cases have been answered and have closed, and every workspace has been moved off the bucket.

**Event 1: the status reads Draining.** The team doesn't act on it, since the status can show early and has no end date. It sends test requests with no sensitive data from each workspace and reruns the listing until no new objects arrive:

```bash
gcloud storage ls --recursive --long gs://acme-claude-retention/8a3f2c1e-5b7d-4e9a-a1c6-2f4e8d0b7c35/safeguards-data/slab/
```

**Event 2: a nightly job applies the Terraform setup file.** The team stops the job, because `terraform apply` would create Anthropic's grants again.

**Event 3: someone proposes deleting the setup file.** The proposal is rejected. Without the file, Terraform plans to destroy all that remains in the state, and `prevent_destroy` no longer blocks it. The file stays with its state.

**Event 4: the Anthropic account team confirms that Anthropic has stopped using the bucket.** Only at this point does the team remove Anthropic's grants, using the values from its last apply:

```bash
terraform destroy \
  -target=google_storage_bucket_iam_member.object \
  -target=google_storage_bucket_iam_member.list \
  -target=google_storage_bucket_iam_member.bucket \
  -target=google_storage_bucket_iam_member.review_object \
  -target=google_storage_bucket_iam_member.review_bucket \
  -var "project_id=acme-claude-storage" \
  -var "project_number=123456789012" \
  -var "organization_id=8a3f2c1e-5b7d-4e9a-a1c6-2f4e8d0b7c35" \
  -var "bucket_name=acme-claude-retention" \
  -var "region=us-east5"
```

The team accepts the plan only if it adds nothing, changes nothing, and destroys `google_storage_bucket_iam_member` resources alone.